The dcf-model skill, which Anthropic publishes in its financial-services GitHub repository for building discounted cash flow (DCF) models, names a rationalization that Claude should reject: "Writing 75+ formulas feels complex, so I'll leave a note for the user to complete it manually." The skill answers that the 75 sensitivity formulas are a required part of the deliverable. It calls them straightforward to write with a loop in Python using the openpyxl library, because every formula follows the same pattern and only the row and column values are substituted.